# The Model Context Protocol in Claude Code

Claude Code ships with an MCP client already inside it. MCP stands for Model Context Protocol, the protocol that allows Claude Code to connect to external services and tools. The connection has two sides. The client lives in Claude Code, and the other side is an MCP server, which provides specific tools, resources or integrations. Because the client is built in, a developer expands what Claude can do and customizes the development workflow by connecting servers to it.

Without any servers, Claude is limited to its built-in capabilities. Each server that a user connects adds custom functionality on top of them.

## What a server can expose

An MCP server offers its functionality to Claude through three main components. They differ in purpose and in who controls them.

| Component | Purpose | Controlled by |
|---|---|---|
| Tools | Taking actions | The model |
| Prompts | Templates | The user |
| Resources | Accessing data | The application |

Tools are described as model-controlled, Prompts as user-controlled and Resources as application-controlled. The pairing is easy to mix up, so it helps to read each row as a sentence. An action is exposed as a Tool, and the model controls it. A template is exposed as a Prompt, and the user controls it. Data is exposed as a Resource, and the application controls it.

## Review questions

1. Where does the MCP client that Claude Code uses come from? It is built into Claude Code.
2. Which component is meant for accessing data? Resources, which are application-controlled.
3. Which component is user-controlled? Prompts, which supply templates.